A special education teacher reworded two directions on a worksheet and edited a paragraph of the plan herself. Now she wants one problem changed, and she fears her edits will be wiped out.

The `k12-lesson-differentiation` skill in anthropics/k12-teacher-skills tells Claude how to revise without losing them. Claude changes `differentiation.json`, the lesson's content file, first. In a Claude Doc it edits just the affected part. If part of the Doc reads differently from what Claude wrote, a person changed it, and Claude leaves it alone unless it is the part Claude was asked to change. On the Design canvas, which holds the printable pages as artboards, Claude reads each affected artboard, keeps the teacher's edits, changes only what was asked and rewrites just that one. It never recreates the canvas.